A hedge fund associate is reviewing an earnings draft and asks when the results were published. Nobody can give the exact date. He wonders whether that alone is reason to halt.

It is, under the workflow in the earnings-analysis skill of the earnings-reviewer plugin in Anthropic's anthropics/financial-services repository. The workflow names red flags, and any one of them means the wrong quarter was obtained. Being unable to state the exact release date is on the list.

The others are a release date more than 90 days old, relying on expectations rather than what was found by searching, not having actually seen a press release or filing confirming the quarter exists, using data from training without searching, and a release dated 2023 or earlier when today is 2024 or later. If any red flag is present, Claude is told to stop, search again and not proceed with outdated data.